A support chatbot was cleared last year for a company's home market. Now a regional manager wants to switch it on in a country where the company has never deployed AI, and she assumes the earlier approval carries over.

The use-case-triage skill in the ai-governance-legal plugin of Anthropic's claude-for-legal repository does not assume that. It applies the registry, red lines and governance tiers configured for the regulatory footprint, meaning the jurisdictions set in the team's practice profile CLAUDE.md. The skill notes that AI rules vary materially by jurisdiction, so a use case classified APPROVED in one footprint may be CONDITIONAL or prohibited in another.

If a deployment touches a jurisdiction outside the configured footprint, the skill tells Claude to surface that and re-triage rather than extend the existing classification by analogy.